**Overriding the CLI's automatic choice of encoding**

Files inlined into a Claude API request by Anthropic's `ant` CLI are encoded without extra work: reference a binary file with a leading `@` in a stdin body or a structured flag value, and it arrives as base64. Sometimes a developer wants to fix the result instead of leaving it to the tool. A field that must hold base64 can demand it, and a field that must hold text can do the same. The prefix for base64 is `@data://`, and the prefix for text is `@file://`.